**Can I drop my own request logging and fetch Claude API prompts and completions from the Compliance API when I need them?**

Keep your logging. Anthropic's Compliance API doesn't include prompt text or model responses from Claude API workloads authenticated with an API key, and it doesn't include them from Claude Console either. Its content endpoints (chats, files, projects, project attachments, and local and remote session transcripts) serve Claude Enterprise data only. One exception exists: a flagged message, which the Safety Cases API returns. That exception covers flagged messages, not your general traffic, so it can't stand in for a record of what your application sent and received.